An organization can close off the Smart Reports rendering that attributes findings to individual, identified members: with the governing setting turned off, no member can open it. Organization admins are the ones who write this setting, and each write leaves a trace in the Compliance API activity feed (GET `/v1/compliance/activities`). The trace is a ClaudeInsightsAttributionSettingUpdated object with the `type` `claude_insights_attribution_setting_updated`.